`claude -p` runs Claude Code non-interactively and, by default, reads a plain-text prompt from stdin. No input format flag is needed for that. Adding `--input-format stream-json` changes what stdin must carry: every message then has to be a newline-terminated JSON line. When the input is ordinary text, remove that flag and pipe the prompt directly:

```bash
echo "your question" | claude -p
```